A nonprofit's volunteer developer wants his Zoom calls to recover by themselves when throttled. The rate-limits reference in the Zoom Plugin, a partner-built Claude plugin in Anthropic's knowledge-work-plugins repository, shows a JavaScript function for this, given here without its logging lines:

```javascript
async function callZoomAPI(url, options, maxRetries = 5) {
  for (let attempt = 0; attempt < maxRetries; attempt++) {
    const response = await fetch(url, options);
    if (response.status === 429) {
      const retryAfter = response.headers.get('Retry-After');
      if (retryAfter) {
        const retryDate = new Date(retryAfter);
        const waitMs = retryDate - Date.now();
        await sleep(waitMs);
        continue;
      }
      const delay = Math.pow(2, attempt) * 1000;
      const jitter = delay * 0.2 * Math.random();  // 20% jitter
      await sleep(delay + jitter);
      continue;
    }
    return response;
  }
  throw new Error('Max retries exceeded');
}
```

On a 429 response, a `Retry-After` header signals a daily limit, so the function waits until that date. Otherwise it uses exponential backoff, doubling the wait on each attempt from 1000 ms and adding up to 20% random jitter. Any other response is returned at once. When the attempts run out, five by default, it throws `'Max retries exceeded'`.